# Troubleshooting: `'claude' is not recognized` in Command Prompt on a work PC

**Symptom.** The Claude Code installer finished on a Windows work computer, but Command Prompt (CMD) doesn't recognize `claude`.

**Possible cause.** The installer leaves PATH, the list of folders the shell searches for programs, unchanged on a Windows work account. You can recognize one because the `USERDOMAIN` and `COMPUTERNAME` environment variables have different values. The installer also leaves PATH alone when your organization's managed settings apply on the computer. A company Mac behaves the same way, and its sign is a `.plist` file in `/Library/Managed Preferences` for an app that isn't Apple's. In each of these setups you add the install directory yourself.

**Diagnosis.** First see whether the program is on disk:

```batch
dir "%USERPROFILE%\.local\bin\claude.exe"
```

`File Not Found` or `The system cannot find the path specified.` tells you there is no native install, so install Claude Code unless you used another method such as npm or WinGet. A listing for `claude.exe` tells you the program is there, and PATH is the next thing to inspect:

```batch
echo %PATH% | findstr /i "local\bin"
```

**Fix.** When that command prints nothing, open System Settings, go to Environment Variables, and add `%USERPROFILE%\.local\bin` to your User PATH variable. Restart the terminal and confirm with `claude --version`.

**Still failing.** An editor passes its own PATH to the terminal inside it, so quit and reopen the editor as well. To see whether the change was stored, run `[Environment]::GetEnvironmentVariable('PATH', 'User')` in PowerShell and look for `.local\bin`.